**Q: I'm new to this. I assume I have to be a Supermetrics customer already before the Supermetrics plugin will work in Claude, correct?**

No, not according to the plugin's listing. The Claude marketplace page for Supermetrics Marketing Analytics states it directly: "No existing Supermetrics account needed." Having an account beforehand is therefore not presented as a prerequisite for the plugin, which the same listing describes as a way to query data, analyze performance and manage ad campaigns across 200+ platforms. You add it to Claude through the "Add to Claude" button on the listing.